OIG exclusions are among the things that the anthropics/healthcare fraud-detection skill checks claims against, and detectors D3 and D10 are the ones that use this data. The list is refreshed monthly and downloads as a CSV from `oig.hhs.gov/exclusions/downloadables/UPDATED.csv`, an address that the skill's REFERENCE-DATA.md describes as a stable URL. Once loaded into the skill's reference database, the exclusions form the `leie` table.